**Q: I'm building a tiny proxy that fetches Claude API tokens through federation. Could you show a full request payload and mark which keys I can drop?**

Send JSON to `POST /v1/oauth/token`. A complete Workload Identity Federation (WIF) body looks like this:

```json
{
  "grant_type": "urn:ietf:params:oauth:grant-type:jwt-bearer",
  "assertion": "<OIDC JWT>",
  "federation_rule_id": "fdrl_...",
  "organization_id": "<UUID>",
  "workspace_id": "wrkspc_..."
}
```

Four keys can never be dropped: `grant_type`, which always has exactly that value, `assertion`, which holds the OIDC JWT from your identity provider, `federation_rule_id`, and `organization_id`, your Anthropic organization's UUID.

The fifth depends on the rule. Your proxy must send `workspace_id` when the federation rule is enabled for all workspaces or for more than one. For a rule with a single enabled workspace you can omit it, and the server picks that workspace.